**Fewer artifact prompts on installs without telemetry**

Turning telemetry off used to mean a prompt for every read of another person's artifact and every data edit in Claude Code. Version 2.1.295, released on October 8, 2026, brought such installs in line with the others. A routine started on schedule or with Run now no longer asked before publishing a new private artifact or updating one the user owns. The per-read and per-edit prompts gave way to the Artifact tool's standard five permission questions.